A veterinary clinic's appointment-reminder writer has worked without complaint for months on Claude Sonnet 4.6, and the contractor who maintains it asks whether anything forces a change. Nothing does yet: requests to `claude-sonnet-4-6` still succeed, because the model remains available on Claude Platform. Its standing has shifted, though. Claude Sonnet 4.6 is now a legacy model, and the current model in the Sonnet line is Claude Sonnet 5.6. Anthropic advises developers on Sonnet 4.6 to consider migrating.

The contractor does not have to work out the differences by trial and error. The Claude Sonnet 5.6 migration guide includes a part written for teams arriving from Claude Sonnet 4.6, describing what changes in that move. A sensible plan is to keep the reminders running on Sonnet 4.6, read that part of the guide, and then schedule the switch to Sonnet 5.6.